**Q: After a server restart we recreate mid-chat system notes from current app state, since we never stored them. The wording comes out almost the same. Good enough?**

No. On Claude API models with preserved thinking, for example Claude Fable 5.1 or Sonnet 5.5+, a `thinking` block is checked against every message that came before it, and mid-conversation `role: "system"` messages are among them. Rebuilding a sent message from current state is an edit like any other, as is rewording or deleting it, and the reasoning after it is lost or the request fails. Persist each reminder and system message with the transcript when you send it, then replay the stored copy unchanged. Sub-agent transcripts need the same treatment. When something changes, append a new message rather than altering an old one.